**Reviewer's questions about the MCP move from `-32002` to `-32602`**

These questions help when assessing a change that adopts SEP-2164, the Model Context Protocol (MCP) proposal titled "Standardize Resource Not Found Error Code" (Standards Track, created 2026-01-28, status Final).

*Is this a real specification change or only a clarification?* It is a real change. The JSON-RPC error code that the MCP specification recommended for a nonexistent resource was `-32002`, and SEP-2164 switched it to `-32602`, known as Invalid Params.

*Which value counts as canonical?* The answer is `-32602`. One step in the proposal's migration path was for the specification itself to document that number as the canonical resource-not-found code.

*How much client breakage did the proposal expect?* Very little. SEP-2164 called the practical impact on clients minimal. The MCP SDKs of that time disagreed about which code to send, so any client robust enough to interoperate with them was already matching multiple codes or treating all errors generically. That reasoning describes such robust clients, so a client hard-coded to `-32002` alone deserves a closer look.

*Does the new code alter who can read a resource or what data is revealed?* It does not. SEP-2164 listed no security implications, since the change touches the value of an error code and leaves access control and data exposure as they were.

*Can the proposal be cited as the current rule?* A Final SEP of this kind is a historical record of the accepted design and omits later protocol changes. The current MCP specification and its changelog are where authoritative requirements are found.